Group sessions with Anthropic's Applied AI team every other week, invitations to hackathons, community meetups and Claude Startup events, and offers on AI-native tools through the Claude Startup Stack all remain available to founders who already hold a membership. A full cohort stopped new applications but did not end these benefits. Anthropic states that the program providing them to early-stage founders, Claude Startups, is continuing for current members.